**When the API ends a resumable request on time limits**

A Claude Messages API request with the Resumable Messages beta enabled can be ended by the API at or before its server timeout. The response then contains just the content blocks that were complete, so the application should handle it as truncated output and not as a finished answer. Requests that do not enable Resumable Messages never see this outcome reported in `stop_reason`. The value that identifies it is `server_timeout`.